A knitting-pattern app wants its sizing agent to carry each customer's preferences from one run to the next. The developer is setting up the container for those notes in Python and wonders whether the description field is just a comment for colleagues.

It is read by the model. In Claude Managed Agents the container is a memory store (public beta), a workspace-scoped collection of small text documents that persists across sessions. Creating one takes a `name` and a `description`:

```python
store = client.beta.memory_stores.create(
    name="User Preferences",
    description="Per-user preferences and project context.",
)
print(store.id)  # memstore_01Hx...
```

The `description` is passed to the agent so that it knows what the store contains, so it should be written for the model and not for humans. For this app, "Each customer's measurements, yarn weights and fit preferences" tells the agent more than an internal ticket number would.